**`HTTPS_PROXY` and `ALL_PROXY` in Claude Code**

`HTTPS_PROXY` or `ALL_PROXY` holds the proxy setting for Claude Code, and its value has to be an http or https URL. Any other value leads to `The proxy setting (HTTPS_PROXY or ALL_PROXY) is not an http or https URL`. A second message, `Timed out connecting through the proxy`, also points to the proxy configuration.